**Experienced admin here. What exactly is the BAA scope for Skills, inference hooks, and the Compliance API under unified HIPAA?**

Each has its own boundary once the unified HIPAA configuration is applied to your Claude Enterprise organization.

For Skills, an Owner must have Skills on, and the Business Associate Agreement (BAA) then covers only the storage of skill files. Actions that skills drive aren't covered, and protected health information doesn't belong in skill names.

Inference hooks are covered after an Owner has set them up, but the endpoint that receives the requests is outside the BAA.

The Compliance API is covered for chat, local session, and cloud session records.